**Registry folders that hide settings**

Darnell, a Windows administrator at a hospital supplier, likes order. Under `HKLM\SOFTWARE\Policies\Claude` he made subfolders for network and model settings and filed each value in one. Claude Desktop on third-party (3P) picked up none of them.

The app never reads subkeys, the nested folders of the registry. Values have to sit directly under the policy key, so Darnell should move everything up to `HKLM\SOFTWARE\Policies\Claude` itself.

The type to use is `REG_SZ`, the registry's plain string, which suits every key. For boolean and integer keys, `REG_DWORD` is accepted as well and is read as its decimal value. An integer setting can thus be the `REG_SZ` text `3600` or a `REG_DWORD` whose decimal value is 3600. After moving the values, he fully quits and reopens the app, since configuration takes effect at launch.